Whether a write targets an entire skill or one of its versions determines the AWS IAM action on Claude Platform on AWS. Writes at the skill level have their own verbs: `POST /v1/skills` takes `CreateSkill`, and `DELETE /v1/skills/{id}` takes `DeleteSkill`. Writes at the version level are treated as changes to the skill, so adding a version (`POST /v1/skills/{id}/versions`) and removing one (`DELETE /v1/skills/{id}/versions/{version}`) both take `UpdateSkill`.